**Q: Argument order doesn't matter for `modernize-assess`, right? I was about to put `--show-secrets` before my system's name.**

Order does matter. The `/code-modernization:modernize-assess` command in Anthropic's code-modernization plugin for Claude Code picks its mode from the start of the arguments. When they begin with `--portfolio`, it runs Portfolio mode on the directory that follows. In every other case it runs Single-system mode and takes the first token as the system name. A flag in first place would therefore be read as the name of the system. Put the system first and the flag after it:

```
/code-modernization:modernize-assess <system> --show-secrets
```

`--portfolio <parent-dir>` is the one form that belongs at the front, because that is what selects Portfolio mode.